Three properties of the effort parameter are worth knowing before it is set in a Claude API request. Its levels differ in how they trade cost against quality. It interacts with thinking, so the two should be considered together. It can also be changed in the middle of a conversation, and there are two ways of doing that. Claude Platform describes the levels, the interaction and both methods at `https://platform.claude.com/docs/en/build-with-claude/effort.md`.